**System prompt: a lever for update frequency**

System prompt instructions can ask Claude for more progress updates, the short notes written between tool calls (beta on Claude Platform). This helps where supported models such as Claude Opus 5.6 or Claude Sonnet 5.6 write fewer notes: at higher effort and in long tool-call chains. Asking doesn't lift the limit of 1 update per tool call. It also doesn't make the text visible. The default `display` value, `"omitted"`, leaves update blocks empty, whereas `display: "updates"` with the `thinking-display-updates-2026-08-18` beta returns their text.